To see which spend limit is in effect for each member of an organization on the Claude platform, alongside how much that member has spent in the period to date, an API caller requests the effective-limit report. The report has one row per member, and the object type of a row is `SpendSummary`. The request that produces it, called List Effective Spend Limits, is:

```
GET /v1/organizations/spend_limits/effective
```